**I'm packaging a Claude Code plugin on npm, and my `postinstall` script does some setup. I figured it would run like in any normal install, but nothing happened. Did I break something?**

You didn't break anything. When a marketplace entry uses an `npm` plugin source, Claude Code fetches the package with the installing user's npm client, but the package's install scripts, such as `preinstall` or `postinstall`, never run. The fetch doesn't install the package's dependencies either.

Dependencies are handled afterward. If the package has a supported lockfile beside its `package.json`, Claude Code installs those Node.js package dependencies in a separate step. Scripts are disabled in that step too, so your plugin can't rely on an install script at either stage.